**Q: I'd love to skip keeping a copy of my Base44 app on my laptop. Someone told me the Base44 plugin for Claude lets my agent work entirely in Base44's cloud, without me pushing or deploying anything. True?**

That matches the `base44-sandbox` skill. The Base44 plugin's listing in the Claude plugin marketplace describes it as a way to develop a Base44 app remotely inside Base44's cloud sandbox, using your own agent. It states two things that this workflow goes without: "no local checkout and no deploy/push commands". The listing adds that the implementation is remote. A separate skill in the same plugin, `base44-remote-dev`, covers connecting a coding agent such as Claude Code or claude.ai to the Base44 sandbox.